**From bundled JavaScript to a platform binary in the Claude Code CLI**

Before April 17, 2026, the Claude Code command-line interface relied on bundled JavaScript. Version 2.1.113 ended that arrangement and introduced an optional dependency specific to each platform as the delivery route for its replacement. What that dependency supplied, and what the CLI began to spawn, was a native Claude Code binary.